The dcf-model skill in Anthropic's financial-services repository attaches checks to the free cash flow build of its Excel discounted cash flow (DCF) model. Before writing formulas, Claude is to confirm that the row numbers match the actual layout and that references point to the correct assumption rows, for instance `$E$21` for the D&A % assumption in the example layout. Formulas are to be tested immediately after creation, and one column is tested before being copied across.